**I closed the crisis support banner in Claude and now I want those links back. Will it reappear?**

Not right away. After you see Claude's crisis support banner, it won't appear again for about two hours. You don't have to wait for it, though. You can always find a helpline at claude.findahelpline.com, a directory of services worldwide maintained by ThroughLine. You can also make a safety plan on Koko's website. Koko is the nonprofit that provides the safety plan tool, and a safety plan is a short, personal guide you can turn to when things feel hard. If you are in immediate physical danger, contact emergency services (911 in the US and Canada, 112 in much of Europe).